A developer for a webinar company is building a storyboard feature that grabs two pictures per second from a Zoom session. A colleague's live replay feature needs 25 pictures per second. They are arguing over whether both features should use the same encoding.

The RTMS media-types reference in the Zoom plugin for Claude settles it with a rule based on frame rate: "Use JPG/PNG when fps <= 5, H.264 when fps > 5". The boundary value of exactly 5 fps falls on the JPG or PNG side.

In Zoom RTMS video parameters, JPG is codec 5, PNG is codec 6 and H.264 is codec 7. The storyboard runs at 2 fps, so it takes JPG or PNG:

```javascript
const videoParams = {
  codec: 5,         // JPG
  resolution: 2,    // HD 720p
  fps: 2,
  data_opt: 3       // Single active speaker
};
```

The replay feature, at `fps: 25`, takes `codec: 7`.